**Q: My nightly `claude -p` job died because my login ran out. Can I see that coming?**

Yes, if you run Claude Code 2.1.318 (November 4, 2026) or later. That release added the date a stored claude.ai sign-in ends in two places. The `claude auth status` command reports it as `loginExpiresAt`, and the JSON results of `claude -p` carry it as `credential_expires_at`. The field names differ, so match the right one for whichever output your script reads.

For jobs that use plain text output, the same release added a one-line warning to `claude -p`. It goes to stderr and starts appearing 10 days before the stored sign-in ends, so make sure your job keeps stderr.

```
claude --version
claude auth status
```

The first command shows your installed version.